**`receive_response()` on `ClaudeSDKClient` (Python Agent SDK)**

`client.receive_response()` is iterated with `async for` after `await client.query(...)` to process Claude's reply. To print the reply's text, keep the messages that are `AssistantMessage` instances, loop over their `content`, and print `block.text` for each `TextBlock`. Here `client` is a connected `ClaudeSDKClient`, and the loop runs inside an `async` function.

```python
from claude_agent_sdk import AssistantMessage, TextBlock

async for message in client.receive_response():
    if isinstance(message, AssistantMessage):
        for block in message.content:
            if isinstance(block, TextBlock):
                print(block.text, end="")
```